The `data_controls` requests set encryption keys or buckets for Claude Models on Google Cloud (Google managed). They are `POST /v1/organizations/providers/google/projects/{project_number}/data_controls` and, for one user profile, `POST /v1/user_profiles/{user_profile_id}/providers/google/data_controls`. A Console Admin API key can't send either, even with **Allow API keys to perform sensitive actions** on in the Claude Console, because it doesn't belong to a user or service account.